keep-keyword-list is the skill in the Keyword Research for Etsy plugin, listed in the Claude marketplace, that looks after a seller's own Etsy keyword list in MakeBox. It can save to that list, show it or clean it up, and this includes phrases pasted from an eRank export. The listing says to use it when a seller wants to save keywords, import an eRank CSV or see saved keywords.